During a long chat, a hospital logistics analyst and Claude have worked out how supply carts move between floors, and the analyst now holds the flow as a Mermaid script, a text description of a diagram. He wants it on a board in Zoom, and he also needs last week's board for comparison.

Zoom Whiteboard for Claude handles both requests, because it brings Zoom's whiteboard collaboration into Claude conversations. It works in three ways. It creates whiteboards from the conversational context, meaning what has already been discussed. It generates whiteboards from Mermaid scripts, so his cart-flow script can become a whiteboard. And it lists or retrieves existing whiteboards on demand, so he can ask for his boards and pull up last week's without leaving the conversation.